Redirecting a Claude Managed Agents agent mid-task is a two-step job: stop it, then tell it the new plan in a subsequent `user` event such as `user.message`. The second step is needed because the stop signal is not shown to the agent as conversation content; the agent only halts. That stop signal is the `user.interrupt` event.